At a board meeting, an investor asks the CTO of a legal-tech startup whether the company is ready to hand harder, higher-stakes work to its automation. The CTO wants a concrete way to answer.

Anthropic's article "Building AI agents for startups", dated November 3, 2025, describes the stage at which a startup is ready to pursue larger challenges. First, AI agents are handling real work across different parts of the business. Second, the company has built and refined core capabilities that multiple people use regularly, which proves agents can deliver meaningful wins. Third, the technical team has gained real experience, with practical lessons learned from getting agents up and running. The CTO can go through these three signs one by one and report which of them the company has actually reached.